**Pensive in stages: from a Berkeley undergraduate's problem to a research paper**

**Founding.** Yoonseok Yang, Pensive's co-founder, started the company during his undergraduate years at UC Berkeley. He had experienced the limits of a large university firsthand: at that huge public school, he said, the ratio of students to teaching assistants and the support available were limited compared to private or smaller schools, and personalized help was difficult to get.

**Model selection.** Pensive evaluated multiple AI models for its AI Teaching Assistant (AI TA) and chose Claude for the majority of its product features, judging by performance in educational contexts. Yang called Claude "consistently the most accurate and reliable model in quality and cost."

**SIGCSE 2025.** Together with UC Berkeley researchers, Yang published a paper at SIGCSE 2025, a top conference in CS Education. It presented the results of deploying the Pensive AI TA in a CS1 course at UC Berkeley with 800 students. "Pensive significantly increased student satisfaction, collaboration, and question volume," Yang said.

**Stated plans.** At the time of its Claude case study, Pensive aimed to build a comprehensive learning record system. Yang's reasoning was that "The best tutor should understand a student's complete assessment history," which would allow guidance based on each student's demonstrated strengths and weaknesses. He also described the company's aim to "supplement areas human TAs can't cover—answering questions at 2 AM or quickly grading hundreds of submissions." The mission, as Yang put it, is to design AI systems that advance students' critical thinking and do not do the work for them.